To keep an API key out of Python source code while developing locally against Claude Managed Agents, let the Anthropic SDK find the credentials itself. Set `ANTHROPIC_API_KEY`, set `ANTHROPIC_AUTH_TOKEN`, or sign in with the CLI command `ant auth login` so that a profile exists. The client picks up credentials from these places when its constructor, `anthropic.Anthropic()`, is given nothing.

```python
import anthropic

# No key in code: credentials come from the environment
client = anthropic.Anthropic()
```